Anthropic's 2026 Agentic Coding Trends Report sorts its eight predicted trends into three categories. Foundation trends are those Anthropic believes will reshape how development work happens. Capability trends look to expand what agents can accomplish. Impact trends are the ones Anthropic anticipates will affect business outcomes and organizational structures. All three groups hold predictions about agentic coding in 2026.